**Q: Just added Claude's Small Business plugin and it feels generic. How do I teach it about my company?**

The plugin's skills ship with defaults written for a typical small business, so tailor them first. Open a new conversation and type this in the chat bar:

```
Customize the "small-business" plugin for me based on my company.
```

Claude asks what your business does, who works with you and what's hardest right now. It rewrites the defaults to match and presents the result as a file card. Select **Save plugin** on that card to add it to your account. Afterward the skills carry your industry, team size, priorities and the way you like things done.